An access token is the credential for reading a flagged message through the Compliance API. It is used in place of a key for that operation. The API's two key types, the Compliance Access Key created in claude.ai and the Console Admin API key created in the Claude Console, are therefore not what that read calls for.